Jonas only wants to use a plugin that another department distributes as a zip file. Claude Code refuses it with `Plugin archive integrity check failed` and `The archive was not installed.` He doesn't control the listing and is tempted to download the zip himself.

The error means the downloaded file's digest differs from the `sha256` value pinned in the plugin's marketplace entry; a marketplace is the catalog Claude Code installs plugins from. The owner may already have corrected the entry, so Jonas refreshes the catalog in a Claude Code session, giving the marketplace's name:

```text
/plugin marketplace update <name>
```

Then he retries the install. If the digests still disagree after the refresh, he asks the marketplace owner which file they pinned before installing, because the URL may be serving a different file than the author pinned.